**Q: Why does Claude Code stop for permission in plan mode when it only wants to open a Chrome tab?**

Plan mode, one of Claude Code's permission modes, shows a permission prompt before Claude opens a new browser tab or records a GIF through the Chrome integration. Two related browser tool calls prompt as well:

- a `tabs_context_mcp` call that sets `createIfEmpty`
- a `browser_batch` call that includes any of these actions

There is one exception. In an interactive CLI session, the GIF-recording and new-tab calls run without a prompt if bypass permissions mode is available and feature-flag fetching is off. Both conditions have to hold for the prompt to be skipped.